**Q: I keep hearing about two money figures for a Claude API latency search. Isn't one budget enough?**

They answer separate questions. The budget for measuring pays for running the search. The cost limit per task caps what each task may cost, and it is needed because the plan puts paid levers (latency changes that cost extra) on the table. Approving the first doesn't set the second.

Unless the user named a limit or said speed at any price, paid levers aren't measured. They are priced and described, marked "not tried: above your cost limit". The exception is a pairing that could stay within the limit, which can still be measured. A larger model or higher effort level is also handled differently: it gets the quick first pass and is judged on the cost measured there.